Before tuning an agent that sorts tenant maintenance requests, its developer wants a reference point: what does a session cost if nothing is ever adjusted? A no-change baseline shows whether later tricks with effort and tools save money.

Anthropic built such a baseline into its August 24, 2026 triage-agent test on Claude Sonnet 5 with the 5-minute prompt cache. With five sessions per arm and costs taken from the `usage` fields at list prices, the arm that kept the default effort throughout and changed nothing cost $0.81 per session.

The comparison needs care, because the arms that made cache-breaking changes started at low effort instead. One of them finished at $0.75, but that lower total reflected its low-effort requests and two baseline sessions compacting a second time, not caching. The developer can follow the same method: run unchanged sessions, price them from `usage`, and record each arm's starting effort.